# Decision Guide: Framing a Participant with `drawParticipant`

In the Zoom Apps SDK Layers API, `drawParticipant` positions one participant's video feed, and immersive mode allows any participant to be drawn. The immersive-mode guide in the Zoom plugin, part of Anthropic's knowledge-work-plugins repository, documents the choices below.

**Which identifier?** Pass `participantUUID`, taken from `getMeetingParticipants()`. The older `participantId` parameter is deprecated.

**Which units?** The fields `x`, `y`, `width` and `height` are PixelValues, written as `"Npx"`, as `"N%"` or as a plain number. The aspect ratio is maintained for width and height.

**Which layer?** The `zIndex` value controls stacking, and a higher number sits above a lower one.

**Which shape?** The optional `cutout` sets the shape of the video and overrides the default. The guide gives each of the six shapes a minimum version:

| Goal | `cutout` | Available from |
|---|---|---|
| Remove the background with AI | `"person"` | v5.9.3+ |
| Rounded rectangle | `"rectangle"` | v5.11.0+ |
| Full, uncropped video | `"standard"` | v5.11.3+ |
| Circle | `"circle"` | v5.11.3+ |
| Square with rounded corners | `"square"` | v5.11.3+ |
| Vertical rectangle with rounded corners | `"verticalRectangle"` | v5.11.3+ |

According to the guide, every shape has 30px rounded corners apart from `"standard"`, whose corners are squared. A layout that calls for square corners therefore uses `"standard"`.

A call that puts a participant in a circle looks like this:

```javascript
await zoomSdk.drawParticipant({
  participantUUID: 'uuid-string',
  x: 0,
  y: 0,
  width: 640,
  height: 480,
  zIndex: 1,
  cutout: 'circle'
});
```